Step 2 of the close-month skill in Anthropic's small-business plugin runs cash-flow-snapshot, with the reconciled month as its historical base. The inputs are closed-month figures: actual accounts receivable (AR) collection timing, actual fixed costs as coded, and actual settlement lag. The output is a 30/60/90-day forecast with confidence bands and named risks. The step has no approval gate of its own, because the forecast is read-only.